**Worked example: fetching a limited, sorted list of webhook endpoints with Terraform**

Suppose you manage an Anthropic organization with the Anthropic Terraform provider (source address `anthropics/anthropic`, in public beta) and want to look at no more than ten webhook endpoints, sorted from oldest to newest. The provider's `anthropic_beta_organization_webhooks` data source returns webhook endpoints in `items`, a read-only Attributes List, and two optional arguments control the size and sequence of that list.

```hcl
data "anthropic_beta_organization_webhooks" "oldest" {
  max_items = 10
  order     = "asc"
}
```

The line `max_items = 10` caps the fetch at ten items. This argument is a Number. Removing the line, or setting the value to 0, removes the cap, and all items are fetched.

With `order = "asc"`, the results are sorted by `created_at` in ascending order. The only other accepted value is "desc", which puts the newest endpoints first. Because `desc` is the default, a configuration that wants newest first can omit the argument:

```hcl
data "anthropic_beta_organization_webhooks" "newest" {
  max_items = 10
}
```

Each returned entry carries two timestamps, both Strings in RFC 3339 format. The `created_at` attribute records when the endpoint was created, and `updated_at` records when it was last changed. Sorting uses `created_at` in both directions, so `order` does not rank endpoints by their most recent change.